Moving from API keys to company-wide seats seemed like simple housekeeping at an elevator-monitoring startup. The startup's API traffic runs under an agreement where prompts are not stored after the response, and its developer expects coding sessions on the new Claude Enterprise seats to inherit that.

They do not. Legacy zero data retention (Legacy ZDR) does not cover Claude Code on Claude Enterprise. That combination has its own ZDR offering, which is available only to qualified accounts on Claude Enterprise and requires separate enablement by Anthropic. It is the single exception to a wider rule: the Claude Teams and Claude Enterprise product interfaces are not ZDR-eligible. The developer should find out whether the account qualifies and have Anthropic enable the offering. Details for Claude Enterprise organizations are at https://code.claude.com/docs/en/zero-data-retention.